Suppose you are writing a `POST /v1/messages` request to the Claude API by hand. An example of such a request has three headers: `anthropic-version: 2026-10-21`, `content-type: application/json`, and one that authenticates you with your Developer API key. That last header is `Authorization: Bearer YOUR_API_KEY`. You may put the key in the legacy `x-api-key` header as a replacement, but pick a single header for the key and don't include both on the same request.